**`!` shell lines in skills behave differently in piped runs**

*Question:* I pipe input into `claude -p`, and my skill has a `!` shell line that uses those piped arguments. It no longer runs the way it did, and Claude ends up handling the command. What changed?

*Answer:* Claude Code 2.1.348 (December 15, 2026) changed this for `claude -p` and piped runs. When a `!` shell line in a skill or command uses piped arguments that go beyond one plain word, the line is left for Claude to run. One plain word is the threshold, so longer piped arguments trigger the new handling. If you trust the arguments, pass them in the prompt instead of piping them in.